Priya Raman runs platform operations for a logistics company. A new team has just been given its own workspace, and she wants to put that workspace on the list kept by the organization's existing telemetry destination without touching the other entries.

The Claude API has an endpoint for this single change, called Add a Telemetry Destination Workspace. A telemetry destination receives spans from workspaces, and its workspace list determines which workspaces it covers. The endpoint adds one workspace to that list per call:

```
POST /v1/organizations/telemetry_destinations/{destination_id}/workspaces/{workspace_id}
```

Priya fills in the destination's `tdst_...` ID and the new workspace's `wrkspc_...` ID. She first checks whether the list is in `include` or `exclude` mode, because being listed starts the flow of spans under `include` and stops it under `exclude`.